**Q: My change to the Anthropic Terraform provider is a tiny one-line fix and the tests pass. It still needs a maintainer to look at it before merging, doesn't it?**

It does. In the anthropics/terraform-provider-anthropic repository, all pull requests require review from at least one maintainer before they are merged. The rule in CONTRIBUTING.md covers every pull request and makes no exception for size, so a one-line fix goes through review like any larger change. Confirming that all tests pass is a step you complete before opening the pull request, and it does not replace the maintainer's review.